On his second rewrite of a GitHub integration, a freelance developer named Tomás is tempted to add a release number to the project's name so he can tell the builds apart. The best practices reference in the mcp-builder skill of Anthropic's anthropics/skills repository advises against that. It lists four qualities for the name of an MCP server: it should be general, it should describe the service being integrated, it should be easy to infer from the task description, and it should carry no version numbers. For Tomás's Python server, `github_mcp` meets all four: it points to GitHub without narrowing to one feature, someone told to build a GitHub integration could guess it, and it stays the same across his rewrites.